**Cloud, git, and cluster credentials that a mount can expose**

Mounting a directory read-only for a Claude Code or Agent SDK agent still lets it read any credentials inside, so several home-directory files call for exclusion or sanitizing beforehand. AWS access keys live in `~/.aws/credentials`, Google Cloud ADC tokens in `~/.config/gcloud/application_default_credentials.json`, and Azure CLI credentials under `~/.azure/`. Plaintext Git passwords and tokens are in `~/.git-credentials`. Auth tokens for Docker registries are in `~/.docker/config.json`, and credentials for Kubernetes clusters are in `~/.kube/config`.